**Who can reach the inference infrastructure behind Claude in Amazon Bedrock?**

*I assumed that since Anthropic makes Claude, its staff operate the servers even when I call it via Bedrock's `bedrock-mantle` endpoint. Is that right?*

That assumption is wrong for this offering. Claude in Amazon Bedrock, which serves the Messages API on the `bedrock-mantle` endpoint, runs on infrastructure that AWS manages. It has zero operator access, meaning that Anthropic personnel have no access to the inference infrastructure. Because of this arrangement, you can build a sensitive application that sits wholly within the AWS security boundary while still using the Messages API shape familiar from the Claude API. Don't confuse it with Claude Platform on AWS, a separate offering on AWS that Anthropic operates.